**Q: I've been working with OneSignal for years. Which tools does its Claude connector have for managing people: user records, aliases, subscriptions?**

The OneSignal MCP server, listed as a connector in the Claude marketplace, includes six tools in this area:

- `create_user`
- `create_subscription`
- `create_alias_by_subscription`
- `create_or_update_alias`
- `get_user_identity`
- `get_user_identity_by_subscription`

Four of the six names begin with `create` and two begin with `get`. Aliases have a pair of tools, `create_alias_by_subscription` and `create_or_update_alias`, and identities have a pair as well, `get_user_identity` and `get_user_identity_by_subscription`. These tools are part of the direct access to OneSignal's customer engagement platform that the marketplace listing says the server gives AI agents.